Block, the company behind Square, Cash App, Afterpay and other financial services, runs an internal deployment of its open source AI agent, codename goose. According to Anthropic's Block case study, the default model behind that deployment is Claude, accessed on the Databricks Data Intelligence Platform. Employees in all roles use the combination to interconnect internal tools and systems, analyze complex data, create SQL queries without technical knowledge, and automate workflows.